**`behavesAs`, the ID sent to the provider, and the context window**

`behavesAs`, a field on an `inferenceModels` entry in Claude Desktop on third-party (3P) 4.29.0 or later, names the Claude model behind an ID without changing what the provider receives. Claude Desktop still sends the entry's `name`. Through an LLM gateway, sessions also assume the context window of the model that `behavesAs` names. With the entry below, requests carry `acme-claude-sonnet`, and sessions through a gateway assume Claude Sonnet 5's window.

```json
{ "name": "acme-claude-sonnet", "behavesAs": "claude-sonnet-5" }
```